**Checking a vendor's AI terms**

Training-on-data, liability, model-change and policy gaps are what Claude for Legal looks for when it reviews a vendor's AI terms. That review is started with `/ai-governance-legal:vendor-ai-review`, the command assigned to the agent named Vendor AI Reviewer. It sits in the `ai-governance-legal` plugin, which Anthropic publishes in the GitHub repository anthropics/claude-for-legal along with other practice-area plugins.